# Troubleshooting: errors and larger token counts after moving from a 4-series model to Claude Sonnet 5.6

**Symptom: a Messages API request that used to work now returns an error.**
Compare the request with the list for your previous model.

- From Claude Sonnet 4.6 (`claude-sonnet-4-6`): thinking budgets, sampling parameters, and forced tool use return errors on Claude Sonnet 5.6.
- From Claude Sonnet 4.5 (`claude-sonnet-4-5`), Claude Sonnet 4 (`claude-sonnet-4-20250514`), or Claude Haiku 4.5 (`claude-haiku-4-5`): the same three return errors, and prefill does too.

Sampling parameters are `temperature`, `top_p`, and `top_k`. Forced tool use is a tool choice of `any` or `tool`. Prefill is an assistant turn that you write at the end of `messages`.

**Symptom: the model thinks although the request never asked for it.**
This is expected. Thinking is always on in Claude Sonnet 5.6, and it is the biggest change from each of the four models above.

**Symptom: identical text now counts as more tokens.**
The same text yields about 30 percent more tokens on Claude Sonnet 5.6 than on any of these four models. The per-token price is lower than on Claude Sonnet 4.6, 4.5, and 4, but higher than on Claude Haiku 4.5.

**Symptom: your own code is clean, yet requests are still rejected.**
A framework or gateway that adapts requests by model ID might be sending settings that the model refuses. Switch to a release that recognizes `claude-sonnet-5-6`.

**Symptom: your old Sonnet model has no migration path of its own.**
For a model older than Claude Sonnet 4, such as Claude Sonnet 3.7, follow the Claude Sonnet 4 steps.